**`/remote-env` in Claude Code**

`/remote-env` is the Claude Code command for choosing a default cloud environment. The default you pick applies to cloud sessions that you start from the CLI. Run it from inside a session, at the start of a message, where Claude Code recognizes commands:

```
/remote-env
```